When a morning-plant-pulse run cannot publish, Claude is told not to claim that a day "is stored" or "was saved". The test used by this skill, part of Anthropic's Claude for Manufacturing plugin, is whether a `set` has returned during that same run. Before that happens, each per-day record that the compute engine wrote to `day_records.json` is described as "computed, not stored".